**MotherDuck in the Claude marketplace: an overview**

MotherDuck appears in the Claude marketplace under the tagline "Get answers from your data." The integration connects AI assistants to a user's MotherDuck data warehouse, and the listing offers an "Add to Claude" button for adding it.

The listing makes three claims about how the integration is used. The first concerns the interface. A person can explore the data in the warehouse, visualize it and manage it by writing in natural language, and the listing states that no SQL skills are required to do so.

The second claim concerns setup. According to the listing, the integration handles real-world data without requiring either semantic models or pre-configuration.

The third claim concerns the assistant's role. The listing compares the connected AI assistant to a data analyst and names four activities that it carries out: exploring, validating, analyzing and visualizing data. It describes this work as iterative, and the stated purpose is to answer the questions that the user asks.

Read together, these claims describe a division of labor. The user supplies questions in ordinary language about data held in MotherDuck, and the assistant does the analytical work on that data. The listing names SQL skills, semantic models and pre-configuration as the three things that are not needed.